**Two POST endpoints for writing memories**

`POST /v1/memory_stores/{memory_store_id}/memories` and `POST /v1/memory_stores/{memory_store_id}/memories/{memory_id}` divide the work of writing to a Claude Managed Agents memory store, the beta feature that carries information between sessions. The shorter URL is create: it puts a new memory at the `path` you supply and does not overwrite. The longer URL is update: it modifies a memory that already exists, selected by the memory ID at the end of the URL.